# Troubleshooting: the Claude Enterprise sign-out endpoint returns an error

This entry covers failures of `POST /v1/organizations/users/{user_id}/sign_out`, the beta Admin API call that signs a Claude Enterprise member out on every browser and device. Errors have the standard Claude API shape, and the specific code is found at `error.details.error_code`:

```json
{
  "type": "error",
  "error": {
    "type": "invalid_request_error",
    "message": "...",
    "details": {
      "error_code": "cannot_sign_out_primary_owner"
    }
  },
  "request_id": "req_018EeWyXxfu5pfWkrYcMdjWG"
}
```

**400 with `organization_not_enrolled_in_beta`.** Your organization doesn't have access to the endpoint.

**400 whose message names a beta value.** The request left out the `anthropic-beta` value. Add `anthropic-beta: admin-user-sign-out-2026-10-08`. The SDK and the CLI send it for you.

**400 caused by the path.** The `id` must begin with `user_`. An email address in that position fails this check, so take the ID from `GET /v1/organizations/users`.

**401.** Check whether the key was sent at all, and whether it is invalid or has been deleted. The same status appears for a key that was created for a parent organization and isn't bound to one organization.

**403.** The key doesn't carry `write:members`, the scope that this endpoint requires.

**404.** Nobody with that ID is a member of your organization.

**429.** The organization has exceeded the rate limit that Admin API endpoints share. Sign-out has no limit of its own, so calls to other Admin API endpoints count toward the same one. The `retry-after` header tells you when to try again.